Keeping secrets such as connection strings out of an AI app's context is a design aim claimed for one of the connectors in the Claude marketplace. Its listing says that it "is designed to keep secrets like connection strings out of your AI app's context." The connector in question is Render's official MCP server, which AI apps and agents use to create, deploy and manage Render cloud infrastructure.